**Reply to an internal help ticket: "The error message tells me nothing"**

> *Our on-premise staging cluster calls the Claude API with Workload Identity Federation. Instead of a token, we get `401`, `authentication_error`, `Authentication failed`. Production has the same issuer URL and works. What now?*

Workload Identity Federation (WIF) trades your pod's projected Kubernetes service account token for an Anthropic access token. The response you pasted is the opaque rejection, and it carries no explanation. A healthy exchange would have returned an `access_token` that starts with `sk-ant-oat01-`, together with `expires_in`, a number of seconds.

The reason for the denial is kept in the Claude Console. Open the authentication history page, which is the history tab under Workload identity: `https://platform.claude.com/keys/workload-identity?tab=history`. Read the deny reason there before you edit anything.

My first suspect is the JWKS, the key set that Anthropic uses to validate token signatures. A JWKS key mismatch causes failed exchanges more often than anything else on the Kubernetes side. If your federation issuer (the record that registers a cluster's issuer URL and keys) uses `inline` mode, fetch the current keys from staging:

```bash
kubectl get --raw /openid/v1/jwks
```

Put the contents of the returned `keys` array into the issuer, without the outer `{"keys": [...]}` wrapper.

Your remark about production matters for where those keys go. When several clusters share an issuer URL, each cluster's JWKS belongs in a federation issuer of its own. If staging has no issuer yet, create one for it rather than editing production's, and bind the staging federation rules only to that new issuer.